**Does my Anthropic admin token authorize the call that disables Google's data retention?**

*I have `ANTHROPIC_AUTH_TOKEN` exported from EFS storage setup and figured I'd reuse it. Also unsure what the URL looks like.*

This request goes to Google, so the bearer token comes from gcloud:

```bash
curl "https://HOST/v1beta1/projects/PROJECT_ID/locations/LOCATION/publishers/anthropic/models/MODEL:setPublisherModelConfig" \
  -H "Authorization: Bearer $(gcloud auth print-access-token)" \
  -H "content-type: application/json" \
  -d '{
    "publisherModelConfig": {
      "claudeFeatureConfig": {"advancedAiEnabled": false},
      "dataSharingEnabledProvider": "MODEL_PROVIDER_UNSPECIFIED"
    },
    "updateMask": "claudeFeatureConfig.advancedAiEnabled,dataSharingEnabledProvider"
  }'
```

Fill `HOST` and `LOCATION` from the endpoint you're changing, for example `aiplatform.us.rep.googleapis.com` with `us`. The call turns off retention and sharing for one Claude model, as Enterprise Frontier Safeguards (EFS, beta) on Google Cloud requires; repeat it per project, model, and endpoint where either is on. Cyber Verification Program users ask their account team first.